The Claude Academy course on building an MCP server has two prerequisites. You should be able to read Python, and you should have called an HTTP API before. With that background, the course shows how to build an MCP (Model Context Protocol) server, which connects Claude to an existing API.